**Q: What goes in a Claude plugin's manifest, and where do I save it?**

Create it at `.claude-plugin/plugin.json` inside the plugin folder. This example has the fields that every Claude surface and Anthropic's directory read:

```json
{
  "name": "expense-reports",
  "displayName": "Expense Reports",
  "version": "1.0.0",
  "description": "File, track, and approve expense reports from a conversation, using your finance system's connector and your company's approval rules.",
  "author": { "name": "Example Corp", "url": "https://example.com" },
  "license": "MIT"
}
```

`version` is the release number that people see for the plugin, and you should raise it on every release. `description` is what people read about the plugin before they install it. `name` is the permanent identity and must not change after release. Keep only the manifest inside `.claude-plugin/`; everything else belongs at the plugin's top level.